**I disabled `navigate` in my browser driver. Should I still add a guard inside the method in case Claude calls it anyway?**

You don't need one for that case. In the beta browser toolset of the Anthropic Python and TypeScript SDKs, a call to a disabled member is refused by the SDK itself. A member is one of the toolset's individual tools, such as `navigate`. The refusal happens before any of your driver code runs, so a guard in the method would never see the call.

Given this Python setup, where `MyBrowser` is your driver class:

```python
browser = MyBrowser(backend, configs={"navigate": {"enabled": False}})
```

a `navigate` call from Claude stops at the SDK and doesn't reach your implementation.